RBAC (role-based access control), plugin marketplaces, and Claude Tag are the resources in the Anthropic Terraform provider that need an Enterprise Admin API key, and the key must carry the scopes for the feature being managed. Claude Managed Agents resources, such as agents, environments, and vaults, follow a different rule: they need an API key or a profile for the workspace.